**Design note: rendering Claude Sonnet 5.5 responses that use extended thinking**

*Goal.* Our chat view calls the Claude API through the Python SDK with `thinking={"type": "adaptive", "display": "summarized"}` and shows both Claude's reasoning summary and its final answer.

*Decision 1: dispatch on type, never on position.* Content blocks in `response.content` are identified by `block.type`, and each type has its own field.

| `block.type` | Field | Contents |
|---|---|---|
| `"thinking"` | `block.thinking` | Reasoning text |
| `"redacted_thinking"` | `block.data` | Encrypted content |
| `"text"` | `block.text` | Final answer |

*Decision 2: treat the reasoning panel as optional.* Effort, set through `output_config={"effort": ...}`, steers how hard the model thinks. At lower levels Claude Sonnet 5.5 may conclude that a question requires no thinking, and no `thinking` block is returned. The view hides the panel in that case.

```python
thinking_blocks = [b for b in response.content if b.type == "thinking"]
redacted_blocks = [b for b in response.content if b.type == "redacted_thinking"]
answer = " ".join(b.text for b in response.content if b.type == "text")
```

*Decision 3: show a placeholder for redacted reasoning.* A `redacted_thinking` block appears on the occasions when safety systems flag Claude's internal reasoning. Either some or all of the thinking block may be encrypted. The view does not print `block.data`, because it is ciphertext.

*Decision 4: store redacted blocks with the conversation.* Hiding a block in the interface must not remove it from the history we send. The Claude API decrypts `redacted_thinking` blocks when they are passed back, and Claude can then continue its response without any loss of context.